**Q: How many test tasks before I can compare designs?**

Ten good tasks is enough to start, according to the Baseline step of Anthropic's single-agent-loop-kit, a starter kit for moving a router-and-subagents system toward one agent loop. What the comparison needs is one shared end-to-end set, meaning tasks that test the whole system and not a single subagent. Your existing evals may already supply that. If they don't, either because there are none or because they only test a part, the Baseline step has Claude build the shared set together with you.